**Q: I expected plain request and response, but everyone mentions "events" in Claude Managed Agents. What counts as one?**

Events are the messages exchanged between your application and the agent. User turns, tool results and status updates are all examples, and the traffic flows in both directions.

In Claude Managed Agents (beta), you send a user message as an event to a session, the running agent instance that handles your task. Claude then runs tools autonomously and streams results back through server-sent events (SSE). Ask it to find and fix a bug, for instance, and your app reads the stream while Claude works with the files and commands. You don't need to build a tool execution layer for that, because the harness provides one.